Short on time, a DevOps engineer at an event-ticketing company copies a storage template out of Anthropic's documentation and queues it for deployment. A colleague stops at the value `o-xxxxxxxxxx`.

That copy of the Enterprise Frontier Safeguards (EFS) CloudFormation template for a customer-held Amazon S3 bucket is for review only and must not be deployed. The placeholder stands in for Anthropic's AWS organization ID, and the roles' trust depends on it. The ingest, read, maintenance, media-erasure and verify roles each trust only AWS account `804820989669`, and only a caller that meets conditions including these:

```yaml
StringEquals:
  aws:PrincipalOrgID: o-xxxxxxxxxx
ArnLike: {"aws:PrincipalArn": "arn:aws:iam::804820989669:role/anthropic-storage-broker-*"}
```

The caller's ARN must match `role/anthropic-storage-broker-*`, and its `aws:PrincipalOrgID` must be Anthropic's organization ID. The documentation copy is useful for reading each role's full policy. The file to deploy is the one that the Claude Console provides.